**Q: Create a Zoom meeting and track attendance: what's the sequence?**

The Zoom plugin (`partner-built/zoom-plugin` in Anthropic's knowledge-work-plugins repository) shows four steps in its webhooks subscriptions reference:

```javascript
// Step 1: Subscribe to meeting events (one-time setup)
await updateWebhookSubscription(token, ['meeting.started', 'meeting.ended']);

// Step 2: Create meeting via REST API
const meeting = await createMeeting(token, { topic: 'Team Standup', type: 2 });

// Step 3: When meeting.started webhook arrives, track it
// Step 4: When meeting.ended webhook arrives, process attendance
```

Subscribing is a one-time setup. `updateWebhookSubscription` is a helper from the same reference that sends a PATCH request with the event list to `https://api.zoom.us/v2/webhooks/options`. After `createMeeting` creates the meeting through the REST API, you track it on `meeting.started` and process attendance on `meeting.ended`.